Launching delegated work and pausing for its outcome are distinct actions, and a coding agent should not bundle them if Claude Fable 5.1, as lead agent, is to continue while subagents run. Suppose the lead starts a subagent on one module, edits another file, and then reaches a step that depends on the subagent's result. The launch was handled by a tool that returned immediately. The pause is handled by a second one: a separate tool the lead can call to wait for a result.